**The SDK session tool runner for Claude Managed Agents**

The session tool runner is part of the Python, TypeScript and Go SDKs. It can run Claude Managed Agents custom tool calls for you, meaning the calls that a session emits as `agent.custom_tool_use` events for your application to execute. The runner skips denied calls and closed calls, serves subagents, reconnects, and retries its sends.